An inline visual from Claude, a diagram or interactive view drawn inside a chat answer, sometimes comes back cramped. The fix is to ask Claude to clean up the formatting. That request usually resolves the problem on the next turn of the conversation, though not in every case.